**Q: Once a PR has been reviewed in Cosmos by Harness, it ships under our existing policies and approvals, correct?**

Correct, according to the Claude Marketplace listing. The capability called "Pull request to production" covers this stage of Cosmos by Harness. A reviewed pull request is ready for Harness agents to test, secure and deploy. They do those three things under the policies, checks and approvals that you already have. The starting condition is that the pull request has been reviewed, and the rules that govern testing, securing and deploying it are the customer's existing ones.